Late in a debugging session, a data engineer called Jonas wants his local tool server to print a startup message so that he knows it launched. He is about to print it to standard output, the way he would in any small script.

An MCP (Model Context Protocol) server running over stdio should log with `console.error`, which writes to stderr. The reason is that stdout carries the protocol itself: it is the channel the server's protocol messages travel on, so log text belongs on the other stream. The example server in the TypeScript SDK v2 guide of Anthropic's mcp-builder skill ends this way:

```typescript
serveStdio(createServer);
console.error("example-mcp-server running on stdio"); // stderr: stdout carries the protocol
```

`serveStdio`, imported from `@modelcontextprotocol/server/stdio`, serves the server that the `createServer` function builds. Jonas gets his startup message on stderr while stdout stays reserved for protocol traffic.